**`CLAUDE_CODE_DISABLE_1M_CONTEXT`**

`CLAUDE_CODE_DISABLE_1M_CONTEXT` is a Claude Code environment variable. Setting it to `1` removes the 1M context variants, the models with a `[1m]` suffix that use the 1M-token extended context window, from the model picker entirely:

```text
CLAUDE_CODE_DISABLE_1M_CONTEXT=1
```

It is one of the remedies for the `Usage credits required for 1M context` error after a `[1m]` model was explicitly selected.